An inspector rejects a lot, and the quality engineer worries that parts from the same run have already shipped. Saying "we found bad parts" or "raise an NCR" (nonconformance report) starts the `ncr-writeup` skill in Anthropic's Claude for Manufacturing plugin. It writes the nonconformance against the specific requirement violated, cited to a document and page instead of merely asserted. It reasons out how many parts are actually suspect and shows that reasoning. Every suspect part is placed across all five locations, and locations nobody has checked yet are not allowed to read as clear. While writing, the skill searches prior NCRs to report whether this has happened before and whether the last fix held. If any parts are already at a customer, it drafts the notification against its contractual clock without being asked. The plugin sends nothing without her say-so.